**Dotfiles keep appearing when Claude Code searches for files by pattern. Can I hide them?**

Those results come from the Glob tool, and it includes dotfiles unless you say otherwise. Set the environment variable `CLAUDE_CODE_GLOB_HIDDEN` to `false` to leave them out. To make it stick across sessions, add it under the `env` key in `~/.claude/settings.json`:

```json
{
  "env": {
    "CLAUDE_CODE_GLOB_HIDDEN": "false"
  }
}
```

The change is limited to what Glob returns when Claude invokes it. `@` file autocomplete, `ls`, the Grep tool and the Read tool all behave the same as before, so don't expect the variable to keep dotfiles out of those.